**Our self-hosted Agent Proxy's systemd unit runs a step as root, so it doesn't qualify for an in-place update. What now, and when can I shut the old one off?**

Set up a new self-hosted Agent Proxy on a machine of its own. That is the route whenever a proxy misses any of the in-place conditions, such as a unit or drop-in that runs something as root.

Don't retire the old proxy right away. Leave it running, with its account, files, and key intact, until a Claude Code runner's session has worked through the new proxy. The exception is an old proxy that may be exposed: the advice to keep it running doesn't apply then, and you handle it as an exposed-machine incident. If your secrets file has an `identity:` entry, limit its cloud access before setting up the new proxy.